`Inherit` is the setting that a Claude Tag workspace or channel returns to when its own On setting is removed. Claude Tag is Claude working in Slack channels, and these per-scope switches exist on the Enterprise plan. Two controls restore `Inherit`: the `Use inherited setting` link under the scope's enable switch, or `Claude Tag version` under `Advanced`. When building a channel allowlist on Enterprise, check the workspace scope too, because launching setup for a single workspace turns that workspace's switch on.